# From prompt to password field: following a credential through computer use

When a task done with the Claude API's computer use toolset (`computer_toolset_20260801`) starts at a sign-in page, the login details pass through several stages.

**Stage 0: decide whether to proceed.** Applications that require login raise the chance of bad outcomes caused by prompt injection. Read Anthropic's "Mitigate jailbreaks and prompt injections" guidance before giving a model such as Claude Opus 5.5 any credentials.

**Stage 1: the prompt.** Supply the username and password inside XML tags:

```text
<robot_credentials>
username: inventory-bot
password: example-password
</robot_credentials>
```

**Stage 2: the surrounding instructions.** Because the request includes the computer use tool, the API produces its own system prompt. It is similar to the tool use system prompt but opens differently:

> You have access to a set of functions you can use to answer the user's question. This includes access to a sandboxed computing environment. You do NOT currently have the ability to inspect files or interact with external resources, except by invoking the below functions.

Anything you pass in the `system` parameter is kept, just as in regular tool use, and becomes part of the combined system prompt.

**Stage 3: the keyboard calls.** Your application executes the member tools that the model requests. Filling a field uses `type`, whose `text` is a literal string entered at the current keyboard focus. Submitting the form can use `key`, whose `text` names a key:

```json
{
  "type": "tool_use",
  "id": "toolu_01D",
  "name": "key",
  "toolset_name": "computer",
  "input": {"text": "Return"}
}
```

`key` also accepts combinations like `"ctrl+s"` and `"alt+Tab"`. A third member, `hold_key`, takes the same kind of key name and holds it down rather than pressing it.